Watching the query monitor for a sports-commentary agent, a developer sees each server asking PostgreSQL the same kind of question many times per second while viewers follow live sessions. He wonders what it is and whether slowing it down would hurt.

This matches event polling. Each self-hosted Claude Managed Agents server with `store.backend: postgres` asks the database for the latest events in the sessions that its clients are streaming. `store.event_poll_interval` (`CMA_STORE__EVENT_POLL_INTERVAL`) sets how often, and the default is `25ms`.

The interval also bounds a delay: an event that another server recorded waits at most about this long to reach the stream. A longer interval means fewer polls and a longer possible wait.

```yaml
store:
  backend: postgres
  event_poll_interval: 100ms
```